# CrowdStrike Charlotte AI: What It Is and Who Uses It

CrowdStrike® Charlotte AI™ is CrowdStrike's agentic security analyst. It delivers agentic capabilities across the Falcon platform, and the Claude Marketplace lists it as an AI-native cybersecurity platform powered by Claude.

Three groups of users are named for the product: security operations center (SOC) teams, threat hunters and IT admins. They use Charlotte AI for two kinds of work. The first is automating workflows across the security lifecycle. The second is orchestrating response actions across their security stack.

To do this work, Charlotte AI brings three components together:

1. **Turnkey CrowdStrike agents**, which come ready-made from CrowdStrike.
2. **AgentWorks**, which is used to develop custom agents.
3. **Agentic SOAR** (security orchestration, automation and response), which provides cross-platform orchestration and natural language interactivity.

The product's Claude Marketplace listing also describes what Charlotte AI, powered by Claude, contributes to difficult cases. It says that Charlotte AI brings advanced reasoning to complex investigations, "pairing autonomous intelligence with the battle-tested judgment of an experienced responder." A second claim concerns where answers come from: "Every answer stays grounded in your own telemetry, detections, and security policies." In that sentence, "your own" refers to the customer organization, so the listing ties Charlotte AI's answers to three kinds of customer material, namely telemetry, detections and security policies.